A Resumable Messages resumption token, which continues a stopped turn in this beta feature of the Claude Messages API, does not have a fixed size. It gets larger as the incomplete block gets larger, and it is counted toward the request size limit. For that reason, an application should avoid keeping the token in a database column or a header that caps how much it can hold.